**Comparison: three ways Meeting Memory by Grain draws on past meetings**

The Meeting Memory by Grain plugin for Claude works from Grain meeting recordings. Three of its components, what-did-we-say, where-things-stand and heads-up, all bring information from past meetings to the user. According to the plugin's marketplace listing, they differ in what prompts them and in what they deliver.

| Component | What it does | When it applies |
|---|---|---|
| what-did-we-say | Answers from the Grain meeting record, with cited evidence | The user asks what was said or decided and why, whether someone actually said or agreed to something, or what keeps coming up |
| where-things-stand | Reconstructs current state from Grain meetings over time | The user asks where things stand or for the latest on an account, project, topic or person, or wants to catch up after time away |
| heads-up | Gives a heads-up from Grain meeting history | The user's work names a specific person, company, account or project |

The first two components respond to something the user wants to know. A user checking whether a colleague really agreed to a plan needs the cited evidence that what-did-we-say supplies. Someone returning from time away, who wants the present picture of a project, is the kind of user that where-things-stand is meant for.

The heads-up component is triggered differently. It acts even though the user didn't ask about meetings, provided the work at hand names a particular person, company, account or project.